# How to list a Claude Tag Bundle's Plugins with curl

Get Bundle Plugins is a beta organization endpoint of the Claude API that returns the identifiers of the Plugins held by a Claude Tag Bundle. These steps call it from a shell.

**1. Set the Bundle's identifier.** The endpoint has a single path parameter, `bundle_id`. It is a string, and a Bundle's identifier starts with `capp_`. Put it in a shell variable:

```bash
BUNDLE_ID=capp_011CZkZjLP1cWxj5EtMmdgbq
```

**2. Make the API key available.** The request below reads it from `ANTHROPIC_API_KEY` and sends it as a bearer token, in the form `Authorization: Bearer $ANTHROPIC_API_KEY`.

**3. Send the request.** Along with the key, this call sends `anthropic-version: 2026-10-21` and the beta header `anthropic-beta: experimental-claude-tag-2026-10-21`.

```bash
curl https://api.anthropic.com/v1/organizations/claude_tag/bundles/$BUNDLE_ID/plugins \
    -H 'anthropic-version: 2026-10-21' \
    -H 'anthropic-beta: experimental-claude-tag-2026-10-21' \
    -H "Authorization: Bearer $ANTHROPIC_API_KEY"
```

The `Authorization` header is in double quotes so that the shell expands the variable. The other two headers hold fixed text and use single quotes.

**4. Read the result.** With HTTP status 200, the body looks like this:

```json
{
  "bundle_id": "capp_011CZkZjLP1cWxj5EtMmdgbq",
  "plugin_ids": [
    "plugin_01JyHfbRkZvD1gW7oTqXc3Ne"
  ],
  "type": "bundle_plugins"
}
```

Here the `bundle_id` field names the Bundle, and `plugin_ids` shows that it holds one Plugin, `plugin_01JyHfbRkZvD1gW7oTqXc3Ne`.